**Why does my C# streaming code send two requests?**

*I store the result of `CreateStreaming` in a variable, loop over it to print text, then call `.Aggregate()` on that variable for the final message. I thought the stream was cached after the first loop, yet the Claude API seems to get called twice.*

It is called twice. In the Claude API C# SDK, each pass over a stream returned by `CreateStreaming` sends a new request, so your loop is one request and `.Aggregate()` is another. Choose one approach. Use `.Aggregate()` alone when only the final `Message` matters. Since you want events as well, collect them in one pass:

```csharp
var aggregator = new MessageContentAggregator();
await foreach (RawMessageStreamEvent streamEvent in client.Messages.CreateStreaming(parameters).CollectAsync(aggregator))
{
    // print text here
}
Message message = aggregator.Message();
```